How does an application know whether to keep working on a computer use task? It checks each Claude API response. Another `tool_use` value in `stop_reason` means Claude wants further desktop actions from `computer_toolset_20260801`, so the application executes them, returns the results and calls the API again. A text response addressed to the user means the task has been completed. This back-and-forth of requests and results, which proceeds without the user contributing anything, is known as the agent loop.